**Q: What values does the `open_telemetry` argument of the Python `Anthropic` client accept? I can't tell whether it wants a boolean or a config object.**

Either form works. In the Anthropic Python SDK, `open_telemetry` is a constructor option that controls OpenTelemetry tracing for the client being built. Passing `False` means that client emits no spans. Passing a dict configures tracing, and its keys include `tracer_provider` (which OpenTelemetry provider to use), `traces` (a nested dict that holds `content_mode`) and `conversation_id`.

```python
from anthropic import Anthropic
from opentelemetry.sdk.trace import TracerProvider

provider = TracerProvider()

traced = Anthropic(
    open_telemetry={"tracer_provider": provider, "traces": {"content_mode": "content"}}
)
untraced = Anthropic(open_telemetry=False)
```

Since the option belongs to each client, `traced` and `untraced` can have different tracing behavior in the same program.